Kofi's instructions for reviewing database migrations are thorough, yet he labelled them only "Migration notes" and worries that his agent will never open them. The label matters in Claude Managed Agents (beta `managed-agents-2026-04-01`). For a skill discovered in a mounted repository's `.claude/skills/` directory, the `description` in the `SKILL.md` frontmatter is what the model, such as `claude-sonnet-5-5`, matches against when deciding whether to open the file. It should read like a trigger that states what the skill does and when to reach for it.

The `cookbook-audit` skill is a good pattern:

```
description: Audit an Anthropic Cookbook notebook based on a rubric. Use whenever a notebook review or audit is requested.
```

Kofi rewrites his line in the same two parts, one sentence for the job and one for the occasion. Repository skills are discovered only on Anthropic-hosted `anthropic_cloud` environments.